**Deleting a vault credential from the command line**

*I just want to remove one credential by hand without writing a script. I've got an Anthropic API key in my shell. What's the curl command?*

Set `VAULT_ID` to the vault that contains the credential and `CREDENTIAL_ID` to the credential itself, then call the Claude API's beta Delete a Credential endpoint:

```bash
curl https://api.anthropic.com/v1/vaults/$VAULT_ID/credentials/$CREDENTIAL_ID \
    -X DELETE \
    -H 'anthropic-version: 2026-10-21' \
    -H 'anthropic-beta: managed-agents-2026-04-01' \
    -H "Authorization: Bearer $ANTHROPIC_API_KEY"
```

The key in `ANTHROPIC_API_KEY` travels as a bearer token in the `Authorization` header, and `-X DELETE` sets the HTTP method. On success you get HTTP 200 and a JSON confirmation whose `type` is `"vault_credential_deleted"`.